**Comparison: what preview users asked of Code Review and what shipped**

Claude Code's Code Review, which reviews pull requests for bugs, went through a research preview before its general availability on October 15, 2026. Anthropic reported that teams in the preview found it was catching real issues before a human reviewer looked at the pull request. Those teams also wanted reviews that were quieter, sized to each change, and faster. Anthropic grouped what it then shipped under three headings: speed, quality and flexibility.

**Speed.** Preview teams asked for faster reviews. In the preview, a review took about 20 minutes. At general availability, Anthropic said, most reviews finished in 6-10 minutes, which it described as about 3x faster.

**Quality.** Among the preview requests was a wish for quieter reviews. Anthropic says the generally available version finds more of the bugs that matter and reports them clearly and concisely. Each finding takes a few sentences to give the problem, what triggers it, and the fix.

**Flexibility.** Teams had also wanted reviews sized to each change. The general availability release lets admins choose one of three review levels for each repository: Quick, Standard or Deep, with Standard as the default. A routine codebase can receive a quick pass, and the most critical ones can receive a deep review. In Anthropic's words, "Every level delivers high-quality reviews."